**Finding token counts and member details in a Claude for Government usage row**

Input tokens appear three ways: `uncached_input_tokens`, `cache_read_input_tokens`, and `cache_creation`, which holds `ephemeral_1h_input_tokens` and `ephemeral_5m_input_tokens`. Beside them are `output_tokens`, `total_tokens`, `server_tool_use`, and `requests`. All of these live in the `usage` object, next to `starting_at`, `ending_at`, and `group`. Grouping with `group_by[]=actor` fills in the member:

```json
"actor": {
  "type": "user_actor",
  "user_id": "usr_00000000-0000-0000-0000-000000000000",
  "name": "Carol Demo",
  "email_address": "carol@agency.example.com",
  "deleted": false
}
```

That is the layout of a row from the `/usage` path of the Analytics API (beta).